**Q: So I mounted a GitHub repo on my Claude Managed Agents session a while back, and now I want to change something on it, but I've only got the session ID. Where do I find the ID of the mounted repo in Java?**

List the session's resources, which are the things mounted into it, with the Java SDK's beta call `client.beta().sessions().resources().list(session.id())`. Then convert the entry to its GitHub repository form and read the ID:

```java
var listed = client.beta().sessions().resources().list(session.id());
var repoResourceId = listed.data().get(0).asGitHubRepository().id();
```

`data()` gives the entries, and `asGitHubRepository()` converts one so that `id()` returns the repository's resource ID. This snippet takes the first entry and assumes it is the repository you want. The resulting ID is what `client.beta().sessions().resources().update(...)` expects, for example when rotating the repository's authorization token.